**My logs show a 200 with a full answer, then the next continue request fails with `thread_not_found`. The only oddity is that a different model wrote that answer. Related?**

Yes. On the Claude API, a message thread (beta, header `message-threads-2026-08-12`) is a conversation held on the server for a short time, and it keeps a single model. When server-side fallback hands a turn to a fallback model, the API delivers that response to you normally but doesn't store the turn. A continue request that puts that response's `id` in `previous_message_id` therefore can't extend the thread, and a fallback-written previous response is one of the causes of the 404 `thread_not_found` error. Keep the answer in your own copy of the conversation and send everything in a new create request.